The usage page for Claude Tag (Claude in Slack channels) is at `claude.ai/admin-settings/usage/claude-tag`, and an admin is the person who changes it. It holds the spend limits and shows how much each channel has spent against its limit. This page is separate from the Claude Tag admin settings at `claude.ai/admin-settings/claude-tag`, and it is not available when the organization bills through a reseller.